**I figured a subagent's allowlist overrides the main agent's, so I could give my research agent broader web access. It isn't working. Why?**

Domain lists don't override one another in a Claude Managed Agents (beta) multiagent session. They combine. With `allowed_domains`, which names the only hosts a tool may reach, `web_search` or `web_fetch` gets to a host only when every applicable list covers that host. With `blocked_domains`, which names forbidden hosts, the lists accumulate, so a host blocked by any of them stays blocked.

As a result, an agent in the `predefined_agents` list of `subagents` can shrink a web tool's reach and can never expand it. If your research agent needs a host that the session agent's `allowed_domains` excludes, adding it to the research agent's list alone won't grant access.